Claude Code's `/ship` doesn't open the pull request for you on Azure DevOps Server, on Gitea, or on GitLab hosted under a subpath. On those hosts you open it yourself. A watch, which is Claude's ongoing work on the pull request from your session, is limited there: it can resolve merge conflicts and push, but it can't see the pull request's checks or comments.